Denied actions are possible on Claude Code v2.1.337 or later when the API no longer accepts Claude Code's own classifier requests and the notice about a session not being eligible for uncharged requests can't wait for an answer. Claude Code doesn't hold the session for a reply in that situation; auto mode stays on and the run continues. Non-interactive mode is an example of a setting where the notice behaves this way.